# How to let your MCP App open your website without Claude's confirmation modal

This procedure is for developers whose connector is published in, or being submitted to, Claude's Connectors Directory and includes an MCP App, an app embedded in Claude. It makes `ui/open-link` requests, which ask Claude to open an external URL, go straight to your site instead of stopping at the **Open external link** modal.

1. **Collect the hostnames your app links to.** Write down every distinct hostname, subdomains included. An entry never covers subdomains implicitly, so `example.com` and `docs.example.com` need one entry each.

2. **Write each one as an HTTPS origin.** Use the form `https://docs.example.com`. That entry matches any `https://` URL whose hostname is exactly `docs.example.com`. Letter case is disregarded, and the port isn't part of the comparison.

   ```text
   https://example.com
   https://docs.example.com
   ```

3. **Check the shape of every line.** Only two shapes count: an HTTPS origin or a custom URI scheme. Anything else is ignored, including a bare hostname such as `example.com`, an `http://` origin, or a malformed value.

4. **Enter the list in your directory listing.** The entries go in the **Allowed link URIs** field, which you fill in when you submit the listing or update it later.

5. **Send each request after a real user gesture.** Allowlisting is only half of the requirement. Trigger `ui/open-link` from something the user actually does in your app, such as clicking a button, because Claude skips the modal only when the destination is allowlisted and a gesture precedes the request.